A theater chain's scheduling agent, built on Claude Models on Google Cloud (Anthropic managed), needs an MCP server that fronts an internal ticket system with no public address. Kenji figures that moving the agent's commands onto the chain's own machines will unlock the connection feature he read about.

That feature is the MCP tunnel, which lets Claude Managed Agents (beta) reach a private MCP server. It is available only on the Claude API, where it is in research preview and needs an access request. Claude Models on Google Cloud (Anthropic managed) and Claude Platform on AWS do not have it, with a cloud environment or a self-hosted sandbox.

Self-hosting does not reroute MCP traffic, because Anthropic, not the worker, connects to MCP servers. It does run bash, file tools, and any custom tools the worker serves inside the chain's network, so Kenji could reach the system with a custom tool.